**Decision guide: system prompt or skill?**

These questions follow the advice in Anthropic's "A guide to the anatomy of effective commerce agents" (September 2, 2026). A skill is a set of instructions that the agent loads when it needs them, and loading one costs a model turn. How often the agent needs the instructions is therefore the main factor.

1. **Is the instruction critical?** Safety and legal rules, brand constraints, and key user facts such as allergies always belong in the system prompt.

2. **Is it relevant to a third or more of traffic?** If so, place it in the system prompt. The share may be anticipated before launch or observed in production. Product search is the commerce example: nearly every session touches it, so it lives in the prompt.

3. **Is it needed less often than that?** Make it a skill. Skills carry the long tail of features.

4. **Can the need for that skill be predicted from a signal you already have?** The page that the user arrived from is one such signal. In that case Anthropic recommends having the harness, the code that runs the agent, inject the skill before the first model call, which skips the extra turn that loading would take.

Two qualifications apply. First, the one-third figure is offered as a good starting point, and the right split depends on how your traffic is distributed and on what agent behavior your evals show. Second, the guide expects the constraints to shift: as models get smarter they cope with longer context and with more skills and tools, so each model generation loosens the limits that lie behind the current placement rules.